**Answers got shorter after we swapped Claude Opus 5.5 for Claude Opus 5.6, with identical prompts. Did we misconfigure something?**

Shorter writing is an expected difference: Claude Opus 5.6 writes more concisely than Claude Opus 5.5. A few other shifts may show up with the same prompts. Claude Opus 5.6 can read more on research tasks, and it can start calling tools before it states a plan. Its time estimates usually assume that the model itself does the work, so when people will do the work, say so in the prompt.

You can steer these behaviors through prompting, so review your prompts as part of the migration. Anthropic's guide "Prompting Claude Opus 5.6" covers how to do that.